The team workspace and CI identity example for the Anthropic Terraform provider (Claude API) is based on `organization/federated-ci` in the `anthropics/terraform-provider-anthropic` repository. It declares five resources:

- `anthropic_workspace`
- `anthropic_service_account`
- `anthropic_workspace_service_account`
- `anthropic_federation_issuer`
- `anthropic_federation_rule`

The last two let the team's GitHub Actions workflows act as the service account, with no credential stored.